The owner of a coffee-subscription site wants a compact inventory of her agents and has been writing a post-processing script to discard most fields. The `ant` CLI for the Claude API can do the trimming itself. The `--transform` flag filters or reshapes a response before printing, using a GJSON path, an expression syntax for selecting parts of JSON.

```bash
ant beta:agents list --transform "{id,name,model}" --format jsonl
```

```jsonl
{"id": "agent_011CYkVwfaEt...", "name": "Coffee Making Assistant", "model": "claude-opus-5-6"}
```

Each agent (a beta resource) becomes one JSON line holding only those three fields. On list endpoints, the expression runs against every item individually and not against the envelope that wraps the list, so she names the item's fields directly.